Around 100 agents sometimes run at once when a certain two-person startup needs a complex build worked in parallel. A task such as a pitch deck goes to Claude Cowork, which can carry it most of the way to completion by itself, a Claude customer case study reports. Cowork and Claude Code are the tools these founders depend on for speed. Their company is Juno, maker of a health assistant for people living with chronic illness.